`egressProxyPacUrl` and system PAC files, the scripts that choose a proxy for each host, changed for local Code sessions in Claude Desktop v6.28899.2 (2026-11-19). In third-party (3P) deployments, except on the Claude API, tools could skip the proxy where the script answered `DIRECT` for a GitHub host. Those tools failed if the firewall blocked GitHub. To keep a host on the proxy, the script had to return the organization's proxy for it.